An Argo CD Application's manifests are the wrong place for your CA's Secret when the Claude Enterprise MCP tunnel stack uses your own certificate authority (CA). Anything kept there is exposed to a prune or a cascading delete, either of which could remove the Secret. Keep the CA's Secret outside those manifests. The warning concerns installs that use your own CA instead of a setup token.